Stopwatch numbers look good for a patch to a car-dealership follow-up email writer, so its author labels the diff "measured". The patch shortens waits on Claude API calls, but no one has yet run it against the eval that scores the emails.

Under the measured latency search, that label is premature. Each change has a status in the options table: kept, dropped, can't tell or not tried. For the first three, the diff tag depends on one more condition. The change is tagged "measured" once it has met the eval, and "quality not checked" until then. Timing alone doesn't earn the first tag, whichever of the three statuses applies, so a dropped change or a can't-tell change follows the same rule as a kept one. The author retags the diff "quality not checked" and changes it after the eval has run.